**Why the MCP release target moves to late March 2027**

Introducing a release calendar and readiness milestones takes time, so the Model Context Protocol (MCP) release previously targeted for December 2026 is proposed to move to March 30, 2027, subject to confirmation in the transition calendar. Planning completed in August 2026 still counts toward that first cycle. For leadership continuity, a release manager learns the job as secondary before leading the next cycle as primary, although the first primary need not have done so. Both the move and the rotation come from SEP-3398, accepted 2026-10-14.